**Q: I'm new to Zoom development and building just a Team Chat bot. Which OAuth option fits?**

Client Authorization, also called the Chatbot flow, is the one for this job. It uses the grant type `client_credentials` and is meant only for building a Team Chat bot whose app needs the `imchat:bot` scope. The Zoom plugin's OAuth flows guide describes it as simpler than Server-to-Server OAuth, the `account_credentials` flow used for backend automation on your own Zoom account. The restriction matters: Zoom's Chatbot flow is limited to Team Chat bot operations, so an app doing something else, such as acting for other Zoom users, needs a different flow.